**Which data leaves an SSH host before a saved session is chosen**

Some conversation content reaches a user's device before any saved session is picked. A session file that ran wholly on Amazon Bedrock, and so passes Claude Desktop's check, has 64 KiB fetched from its start and 64 KiB from its end. The remaining files in that folder give up four details only: file name, project folder name, size, and time. This transfer happens when the user types `/resume` in a new Code session on a Linux or macOS SSH host, a feature for Amazon Bedrock that needs Claude Desktop 6.28899.6 or later.